# `app.ontoolinput` and `app.ontoolresult`

`app.ontoolinput` and `app.ontoolresult` are handlers on `App`, the JavaScript browser client of the MCP Apps SDK (1.x). They run inside an MCP App, which is interactive UI that an MCP server renders in a Claude conversation. `ontoolinput` receives the tool call's `arguments`. `ontoolresult` receives the result that the host pushes, including `structuredContent` and `content`. The quickstart's dice UI draws from `structuredContent` and falls back to `content?.[0]?.text` when that object is absent.

```js
const $ = (id) => document.getElementById(id);
let lastArgs = { sides: 6, count: 1 };
const show = ({ structuredContent: sc, content }) => {
  $("summary").textContent = sc ? sc.count + "d" + sc.sides + " → total " + sc.total : (content?.[0]?.text ?? "?");
};
app.ontoolinput = ({ arguments: args }) => { if (args) lastArgs = { ...lastArgs, ...args }; };
app.ontoolresult = show;
```